**When `PostToolUseFailure` does not fire**

Claude Code's `PostToolUseFailure` hook covers only tools that began executing. It stays silent for calls rejected beforehand: an unknown tool name, input that fails schema or tool-specific validation, or a permission denial. Validation rejections are returned as `tool_use_error` results before any hook runs, which means `PreToolUse` is skipped along with `PostToolUseFailure`. A permission denial differs in one respect, since `PreToolUse` does fire for it.